**The Microsoft 365 connector in Claude**

The Microsoft 365 connector gives Claude access to five kinds of content in a user's Microsoft workspace: the Outlook calendar, email, SharePoint documents, OneDrive files, and Teams conversations. It is located in Claude under Settings > Connectors. For a task such as planning the week from Outlook meetings and messages, this connector supplies the context that Claude needs in order to analyze the schedule and the inbox.